**Where DirectoryAdded output goes**

`DirectoryAdded` hook output in Claude Code is surfaced according to the `source` of the add. For `slash_command`, meaning `/add-dir`, a returned `systemMessage` or a hook failure makes Claude read that value and the failure count, then reply without waiting for your next prompt. You see only the reply, and full failure output goes to the debug log. For `register_repo_root`, the SDK control request, Claude Code writes `systemMessage` output and failure output to the debug log only.